`SendMessage` is the Claude Code tool that Claude uses to send a message to another agent or session. It has three kinds of recipient: a teammate in an agent team, a subagent that Claude resumes by agent ID or name, and another of your own Claude Code sessions. The companion tool `ListAgents` shows which agents and sessions can be messaged, and it appears only in sessions where cross-session messaging is enabled.